**Q: We serve three workloads on Claude Opus 5: ticket tagging, general chat, and a tough autonomous coding agent. One effort setting for all, or several?**

Probably several, chosen by measurement. Effort is the parameter that controls how much the model thinks. Begin each workload at the default, `high`, then let your evals move it. Where quality holds at `low` or `medium`, use them liberally: on Claude Opus 5 they give strong quality at a fraction of the tokens and latency of higher settings, and they are your primary control for token cost and response time. Tagging and chat are worth testing there. Your coding agent is the candidate for `xhigh`, the step up for demanding coding and agentic work.